**`"isError": true` and visibility to the model**

In the Model Context Protocol (MCP), a tool result with `"isError": true` is a Tool Execution Error. SEP-1303 (created 2025-08-05, status Final) marks this kind of error as visible to the model: it is forwarded back, so the validation message lands in the model's context window. The SEP's reasoning is that the model can then understand what was wrong with its arguments and correct itself in a new `tools/call`. Protocol Errors differ, because the MCP client catches them at the application level. The current MCP specification, not the preserved SEP, gives the authoritative requirements.